Splitting work for parallel Claude Code sessions means dividing it into tasks that touch different files. The engineer uses the plan produced in plan mode to see where the work is independent, and each independent task can go to its own session in its own Git worktree. There is an exception for overlap: tasks that share files run in a single session, one after another.